**Q: I added `task_budget` to a plain `client.messages.create()` call in Python. Is that the whole setup for letting Claude pace its token use?**

Two more conditions apply. Task budgets, which give Claude an advisory token allowance for a full agentic loop, are a beta feature on Claude Platform. The request must carry the beta header `task-budgets-2026-03-13`, and the model must be one of the select models that support the feature on your platform. In the Anthropic Python SDK, use the beta client and pass the header through `betas`. This example uses Claude Sonnet 5.6, which is supported on the Claude API:

```python
client = anthropic.Anthropic()

with client.beta.messages.stream(
    model="claude-sonnet-5-6",
    max_tokens=128000,
    output_config={"task_budget": {"type": "tokens", "total": 80000}},
    messages=[{"role": "user", "content": "Find and fix the failing tests."}],
    betas=["task-budgets-2026-03-13"],
) as stream:
    response = stream.get_final_message()
```